**Exercise set: valid and invalid `SKILL.md` frontmatter for Agent Skills**

An Agent Skill packages instructions and optional resources for Claude. It must have a `SKILL.md` file that starts with YAML frontmatter, a block of fields between two `---` lines. Two fields are required, `name` and `description`. Try each exercise before reading its answer.

**1. Which names are allowed?** `Invoice-Parser`, `invoice_parser`, `invoice-parser-2`, `claude-invoices`

Only `invoice-parser-2`. A `name` is limited to lowercase letters, numbers, and hyphens, which rules out the capitals in the first candidate and the underscore in the second. The fourth contains `claude`, one of two reserved words (`anthropic` is the other). A name also has a ceiling of 64 characters and may not include XML tags.

**2. What is wrong with `description: Parses invoices`?**

It passes the formal limits, since it is non-empty, free of XML tags, and well under the 1,024-character maximum. It still does only half the job. A description has to say what the Skill does and also when Claude should use it.

**3. Is `description: <task>Parse invoices</task>` acceptable?**

No. XML tags are forbidden in both required fields.

**4. Write a complete file.**

```markdown
---
name: invoice-parser-2
description: Pull vendor, date, and totals from invoices. Use when the user shares an invoice or asks what a vendor billed.
---

# Invoice Parser

## Instructions
1. Find the vendor name and invoice date.
2. List each line item, then the total.

## Examples
Request: "What did this supplier charge us?"
Result: vendor, date, line items, total.
```

Below the frontmatter comes a Markdown body. The standard template uses a title, an `## Instructions` section with clear step-by-step guidance, and an `## Examples` section with concrete uses.